# Annotated file: three overrides on a self-hosted Claude Managed Agents server

A self-hosted Claude Managed Agents server takes each setting from an environment variable first, then from its YAML settings file, then from the default. The file below overrides three defaults, and the notes cover both what it changes and what it leaves alone.

```yaml
server:
  id_marker: none
logging:
  format: json
  level: warn
```

**`id_marker: none`.** The marker is the text that follows the prefix in each ID that the server creates. The default, `local`, produces session IDs like `sesn_local_01…`. Here the IDs look like `sesn_01…`, which is the form that the hosted service uses.

**`format: json`.** The only other accepted value is `text`, the default.

**`level: warn`.** This names the lowest level that gets logged, chosen from `debug`, `info`, `warn`, and `error`. The default is `info`, so this server drops the `info` messages that a default server would write.

**No `server.addr`.** The server listens on its default address, `127.0.0.1:8400`.

**No `store` section.** With nothing else setting `store.backend`, data lives in `memory`, and every restart erases it.

**No API key.** Credentials never go in the file, so a server API key would arrive as `CMA_SERVER__API_KEY`. On the `memory` store it is optional: a server given no key generates one, saves it in a file, and logs the file's path. That changes with `store.backend: postgres`, where `server.api_key` is required unless `auth.refuse_server_api_key` is `true`.

A misspelled key, such as `id_maker`, stops the server from starting, and the error says where the unknown key is.